Stopping an agent mid-task, pointing it at different work, reading its responses from a stream and replying when it pauses for input all rely on one mechanism. Each is done with events, some sent by your application to the agent and others sent back by the session. That two-directional flow of events is how an application communicates with Claude Managed Agents, a beta feature.